**Q: I'm cautious about letting Claude Cowork loose on a folder where it will rename a hundred files. Can I see what it intends to do before it starts?**

Yes. Put the request in your prompt: ask Claude to share its plan and wait for your OK. For an audit-prep task in the Claude desktop app, you could end your instructions with a line like this:

```
Share your plan first and wait for my OK.
```

That lets you review the approach before Claude carries out the task. Claude may list its steps and mark each one done as it works, but if you want to approve the plan in advance, state that in the prompt.